When deciding what an interview should assess, a small business can start from six areas and adapt them to the role. They are adaptability and learning, domain/technical skills, collaboration and influence, ownership and accountability, problem-solving and analytical thinking, and communication and stakeholder management. Anthropic's small-business plugin gives these as the typical competency areas for the Competency Question Bank, the question-holding part of the guide that its job-post-builder skill describes.